Plans changed at a concert venue operator: after deploying a new self-supplied certificate authority (CA) to its Claude Enterprise MCP tunnel, the team wants the previous one back. That works provided the old CA is still active and has more than 90 days left.

On Helm, they set `certificates.caSecret` to the old Secret's name, run setup again (`helm upgrade` with `--set setup.force=true`), then repeat the check and restart using the old `ca.crt`. `helm rollback` wouldn't do this. On Docker Compose, they redo the issuing and checking steps with the old CA's files, copying the certificate to each added host as well.

All of it must finish before anyone revokes the new CA, and the old CA must not be revoked. Last, they revoke the unused certificate and, on Helm, delete the new Secret.